**Q: I'm moving a web app from Zoom's full-page meeting UI to the embedded one. The join options should carry over unchanged, password field included, right?**

No, the password field is spelled differently. The Zoom Meeting SDK for Web has two integration options: Client View, the full-page Zoom interface, and Component View, the embeddable one. The `zoom-meeting-sdk-web` skill, part of the partner-built Zoom plugin in the anthropics/knowledge-work-plugins repository, warns that Client View uses `passWord` with a capital W, while Component View uses all-lowercase `password`. Its troubleshooting table lists this as the "passWord" typo. Rename the field when you switch views:

```javascript
// Client View
ZoomMtg.join({ signature, meetingNumber, userName, passWord });

// Component View
await client.join({ signature, sdkKey, meetingNumber, userName, password });
```